**Any gotchas with the upload argument before I ship Claude Files API code in PHP?**

Watch for two. In the Anthropic PHP SDK, the `file:` argument of `$client->files->upload()` accepts a `FileParam` or a string, and both common mistakes come from that signature.

First, a raw `fopen()` handle is neither type, so passing it raises a `TypeError`. Second, a plain string is uploaded as the file's contents. Pass `'minutes.txt'` and the uploaded file contains the text `minutes.txt`, because the SDK does not open it as a path.

Wrapping the opened handle avoids both problems:

```php
use Anthropic\Core\FileParam;

$file = $client->files->upload(
    file: FileParam::fromResource(fopen('minutes.txt', 'r'), contentType: 'text/plain'),
);
```

Using `$client->files` without a beta header requires SDK 0.43.0 or later.